**Channels shared across Enterprise Grid workspaces (Claude Tag)**

A channel shared across workspaces in a Slack Enterprise Grid takes its Claude Tag settings from the **Slack** page only, the page under **Claude's access > Channels** that holds settings for the whole organization. For that reason it can't serve as a chosen channel when an admin limits Claude to specific channels. This differs from a Slack Connect channel, shared with another company, which can be chosen once its guest setting is **Channel only** or **Full access**.